A sailing school's handbook builder downloads chat attachments and project documents through one route without trouble. When the developer feeds it the lesson handouts that Claude generated, some arrive and others fail:

```text
Invalid claude_file_id format: 'claude_gen_file_01TbR8wAcCeFhJkLnPqStUvX'
```

The route is the set of file endpoints in Claude's Compliance API, `/v1/compliance/apps/chats/files/*`, and the failure is a 400 `invalid_request_error`. These endpoints take IDs from the `files` array and project file IDs, `claude_proj_file_...` among them. From a chat message's `generated_files` array they take only the `claude_file_...` form and refuse `claude_gen_file_...`, which explains the mixed results.

To get content or metadata, send every ID from `generated_files` to `/v1/compliance/apps/chats/generated-files/*`, which accepts both forms.